**Our research bot runs Claude Fable 5.1 and finance wants a smaller bill. What would Fable 5.2 trade away?**

**Answer:** Several points of score, going by Anthropic's November 3, 2026 DeepResearch Bench II runs, which tested Claude Fable 5.2 before its release. On the 44 tasks that every setting answered and the judge fully graded:

| Effort | Fable 5.1 cost per task | Fable 5.2 cost per task | Fable 5.2 score gap (95% interval) |
| --- | --- | --- | --- |
| `low` | $3.85 USD | $1.50 USD | -5.8 (-8.0 to -3.5) |
| `medium` | $4.77 USD | $2.20 USD | -7.0 (-9.3 to -4.8) |
| `high` | $6.10 USD | $4.86 USD | -4.7 (-6.4 to -3.1) |

All three intervals exclude zero. Costs are model tokens at list prices. Test the switch on your own tasks first.